**Two places for a screenshot, one of them prunable**

A browsing agent captures a screenshot at each step, and the harness chooses where to put it. Posted in a plain user turn, it can be removed only by the client, because the Claude API offers no server-side way to prune it; on models with preserved thinking such as Opus 5.5, that removal invalidates later reasoning. Old tool results, by contrast, can be cleared by server-side context editing, which is not an edit. Downscaling at ingestion is still preferred, and the next-best choice is returning the screenshot inside the capturing tool's `tool_result`.